Volunteers at a food bank charity sign up with their own email addresses, while paid staff use the charity's domain. The charity's developer sees volunteer sign-outs in records from early November 2026, none later, and an empty organization value on all of them.

Claude Platform's Compliance API Activity Feed treats some activities, `user_logged_out` among them, as belonging to a member's account rather than to one organization. Their `organization_id` is therefore `null`. The feed records them only for members whose email address is on a domain that the parent organization has verified.

The older volunteer entries have a dated explanation. Until about 17:00 UTC on November 13, 2026, the feed could also record these activities for members on other domains. Those entries stay in the feed. The developer's code should accept a `null` organization and expect new account-level entries only from verified domains.